**Half the useful information in our lease agreements sits in scanned signatures pages, floor-plan pictures, and rent tables. Is Claude's PDF feature only good for the paragraphs?**

It covers more than paragraphs. With PDF support on Claude Platform, you supply a PDF and ask about any text, pictures, charts, and tables inside it, so the rent tables and floor-plan pictures are valid subjects for a question. Pulling key information out of legal documents is one of the typical jobs for the feature. Others include analyzing financial reports along with their charts and tables, helping translate a document, and converting what a document contains into a structured format. For your leases, that could mean asking for the parties, dates, and rent figures as structured output.